**Q: I'm reading through the Canopy project in Anthropic's long-horizon coding agent demo. I assume `types.ts` in the shared package is where you hand-write the TypeScript interfaces to match the schemas?**

No, nothing in that file is written by hand. The Canopy build plan, in the archived `riv2025-long-horizon-coding-agent-demo` repository, describes `shared/src/types.ts` as `z.infer<>` types and marks them "NEVER manually written". They are derived from the Zod schemas instead.

The `@canopy/shared` package depends on `zod` and keeps those schemas in `src/schemas/`, with files for common, project, issue, sprint, board, comment and search. The common file covers enums, pagination and error schemas. Alongside the schemas and types, the package holds `endpoints.ts`, a route map with typed requests and responses.